**Once a call is allowed, my client executes it, whatever the tool type?**

*That's how I read the permissions in Claude Managed Agents. Checking before I write the Python.*

Only for custom tools. Anthropic's reference loop (`anthropic` 2.19.0 or later, the first version with permission policies on custom tools) looks up the call's recorded state and falls back to its `evaluated_permission`. On `ask` it prompts the user, for any tool type. On `allow` it runs the tool only for `agent.custom_tool_use` calls. On `deny` or closed it does nothing. Any other value on a custom tool call raises `RuntimeError` instead of running the tool.

```python
state = states.get(call.id, call.evaluated_permission)
if state == "ask":
    return confirm
if call.type != "agent.custom_tool_use" or state in ("deny", "closed"):
    return None
if state == "allow":
    return run
raise RuntimeError(f"Not running {call.id}: its permission is {state}")
```

`confirm` prompts the user and `run` executes the tool.